**Why Claude starts forks unprompted in Claude Code**

If Claude launches a subagent that carries your full conversation history without you having started it yourself, you are seeing a fork created under fork mode. Whether that mode is enabled by default depends on your version and session type. Interactive terminal sessions have had it on by default since Claude Code v2.1.232, and v2.1.302 is the version from which it is the default in general.